`mentionPatterns` is the list of regular expressions that the Claude Code iMessage plugin treats as mentions in group chats. It is needed because iMessage has no structured @mentions: the `@Name` highlight is presentational styling, and nothing in the `chat.db` database marks it as a mention. Under the default `requireMention: true`, a regex match is the only trigger. At least one pattern must be set before a group is opted in, or no message will ever match.

```
/imessage:access set mentionPatterns '["^claude\\b", "@assistant"]'
```